**Deciding whether a language migration is worth starting**

A team weighing a move to another programming language needs an assessment and a verdict before any code is translated. Anthropic's Claude Code Migration Kit, in the GitHub repository anthropics/code-migration-kit-with-claude-code, supplies a prompt for that first step. Nothing has to be prepared ahead of it, and the user fills in only `[target language]` and `[kit path]`. Its output is a report with a verdict, not code. That prompt is number 00, stored as `prompts/00-feasibility.md`, and it comes ahead of every other prompt in the kit.